**Q: What does the output look like after the Common Room prospect skill scores my attendee list?**

List Mode, the skill's procedure for qualifying a list the seller brings, has Claude present a table with the Strong-fit rows first, along with counts. Strong is the top of four fit ratings, the others being Possible, Poor and Unknown. The table has six columns:

```
| Name / Company | Identifier | In CR? | Fit | Why | Proposed action |
```

The identifier is the row's email, LinkedIn URL or domain, and "In CR?" shows whether the record is already in Common Room.